Unencrypted standard output, standard error, a return code and file identifiers from the code execution tool travel together in one object in the Claude Messages API. The two streams are the strings `stdout` and `stderr`, and `return_code` is a number. Files appear in the `content` array as items of type `code_execution_output`, each identified by `file_id`. This object is the `code_execution_result`.

```json
{
  "type": "code_execution_result",
  "content": [
    {"type": "code_execution_output", "file_id": "FILE_ID_1"},
    {"type": "code_execution_output", "file_id": "FILE_ID_2"}
  ],
  "return_code": 0,
  "stderr": "",
  "stdout": ""
}
```